Raw responses from the Claude Models API are JSON, which can lead Python developers to index the SDK's result with square brackets. That attempt fails with `TypeError`. The Anthropic Python SDK turns every field, including the nested `capabilities`, into a typed attribute, so the working form is attribute access:

```python
m = client.models.retrieve("claude-opus-4-8")
if caps := m.capabilities:
    caps.image_input.supported   # correct
    # caps["image_input"] raises TypeError
```